Before committing a new exercise, Ingrid has a habit of deleting local leftovers by hand: the file holding her key, a JSON store, and Python's cache folders. She then recreates her key file every time she wants to run something.

In anthropics/agent-sdk-workshop, the workshop repo for the Python Claude Agent SDK, that routine is unnecessary. The repo's `.gitignore`, the list of paths that Git leaves out of commits, already covers these three:

```
.env
memory_store.json
__pycache__/
```

The `.env` file is the one that setup creates with `cp .env.example .env` and where the API key is pasted, so Ingrid can leave it in place while she commits. She does need to put the key in the right file. `.env.example` is not among those three entries, and editing it instead of `.env` is one of the setup mistakes that `./workshop check` catches.